On Amazon Bedrock (bedrock-runtime), a request body's `anthropic_beta` array is where `thinking-display-updates-2026-08-18` goes when an app wants to show Claude's status notes between tool calls. The feature, named progress updates, has beta status there and on six other platforms: Microsoft Foundry, Claude Models on Google Cloud (Google managed), Claude Models on Google Cloud (Anthropic managed), Claude Platform on AWS, Amazon Bedrock and the Claude API. It works on select models, such as Claude Opus 5.6.